# Worked example: getting a server to start on Windows

A developer on Windows has finished the Ruby client from the Model Context Protocol (MCP) "Build an MCP client" tutorial. The client, `client.rb`, takes the path of an MCP server script and starts that server. Her server is a Ruby file named `weather.rb` in the `mcp-server` folder under `C:/projects`.

Her first attempt ends with `Failed to spawn server process`. This message calls for confirming that the command needed to run the server is available, whether that is `ruby`, `python3` or `node`. Since her server is written in Ruby, `ruby` is the command she makes available.

She then tries a relative path:

```bash
bundle exec ruby client.rb ./server/weather.rb
```

This time the client prints `Server process has exited`. That error, like `Failed to write to server process`, means checking the server path and running the server command directly to see whether it starts.

She double-checks the path and finds that it doesn't point to her script. When a relative path isn't working, an absolute one is the fix to try. Windows paths should use forward slashes or escaped backslashes, and either form works:

```bash
bundle exec ruby client.rb C:/projects/mcp-server/weather.rb
bundle exec ruby client.rb C:\\projects\\mcp-server\\weather.rb
```

She also verifies the extension. Ruby servers end in `.rb`, Python servers in `.py` and Node.js servers in `.js`, so `weather.rb` is correct. Running the server command by itself shows that it starts, and she relaunches the client with the absolute path.